**Q: Can I trust SDK and API names as written in the Zoom plugin's macOS Video SDK material when I ship?**

Check them first. The Video SDK macOS 5-Minute Preflight Runbook in the partner-built Zoom plugin for Claude warns that SDK and API names can drift by version, and it tells you to validate the current names against the docs or raw docs before release.

It lists where to look. The official docs are https://developers.zoom.us/docs/video-sdk/macos/ and https://marketplacefront.zoom.us/sdk/custom/macos/annotated.html. The raw docs are given as two repository paths:

- `tools/zoom-crawler/raw-docs/developers.zoom.us/docs/video-sdk/macos/`
- `tools/zoom-crawler/raw-docs/marketplacefront.zoom.us/sdk/video-sdk/macos/`